The rollout objective is the written goal that every decision in a Claude Enterprise deployment should trace back to. Pluto, the example company in Claude Academy's Claude Enterprise course, aims to have every business unit using Claude in daily work by the end of the quarter, measured as weekly active usage in each unit, without a single security escalation from Payments & Trust. If an administrator finds a decision hard to explain against the objective, it deserves a second look before stakeholders see it.